**Create Environment URL and signing on Claude Platform on AWS**

`https://aws-external-anthropic.$AWS_REGION.api.aws/v1/environments` is the address of the beta Create Environment endpoint on Claude Platform on AWS. A POST to it is signed with AWS Signature Version 4 (SigV4) rather than authenticated with an Anthropic API key. In curl, `--aws-sigv4` gives the region and the service name `aws-external-anthropic`, and `--user` supplies the AWS access key ID and secret access key.

```bash
curl https://aws-external-anthropic.$AWS_REGION.api.aws/v1/environments \
    -H 'Content-Type: application/json' \
    -H 'anthropic-version: 2026-10-21' \
    -H 'anthropic-beta: managed-agents-2026-04-01' \
    --aws-sigv4 "aws:amz:$AWS_REGION:aws-external-anthropic" \
    --user "$AWS_ACCESS_KEY_ID:$AWS_SECRET_ACCESS_KEY" \
    -H "x-amz-security-token: $AWS_SESSION_TOKEN" \
    -H "anthropic-workspace-id: $ANTHROPIC_AWS_WORKSPACE_ID" \
    -d '{"name": "python-data-analysis"}'
```